The speed-to-lead skill in Anthropic's Small Business plugin uses a standard reply for Qualified leads, kept under 100 words. Its greeting and sign-off follow the business owner's voice profile, and the calendar slots it offers must be real ones. The template in `response_patterns.md` reads:

```
<Greeting per voice profile>

<Answer their specific question.>

<Confirm you can help, in one line.>

<Two or three real calendar slots.>

<Sign-off per voice profile>
```